**Is there anything in the Zoom plugin for Claude about building my own video UI on iPhone, or only the web?**

Yes, iOS is covered. The Zoom plugin, a partner-built Claude plugin in Anthropic's knowledge-work-plugins GitHub repository, includes a platform skill for the iOS Video SDK. That skill is meant for building custom iOS video experiences, and it names both UIKit and SwiftUI as options for the interface. Its overview file is at `partner-built/zoom-plugin/skills/video-sdk/ios/ios.md`. The plugin as a whole helps with planning, building and debugging Zoom integrations, and the iOS overview links out to Zoom's documentation at https://developers.zoom.us/docs/video-sdk/ios/ for more detail.